**Q: My understanding is that math-olympiad's verifier doesn't take a cited theorem on trust and re-checks whether its conditions really apply. Correct? And does it look at infinite sums too?**

Correct on the first point, and yes on the second. In the math-olympiad skill (anthropics/claude-plugins-official), verifier agents attack a proof with numbered patterns. Pattern #5 says that for each invoked theorem, the hypotheses are re-checked from scratch. The skill's example is that "continuous on [0,1]" is not the same as "continuous on ℝ".

Infinite sums fall under pattern #6. It applies to any infinite sum that the proof has "bounded" via a regularized value. The verifier checks the boundary, because if there is a pole there, the sum diverges.